A request that adds and removes several IP allowlist ranges never leaves the list half changed, because the Claude Admin API (beta) stores the complete set of changes or stores nothing. Ranges may come back in a different order than sent: `2001:db8::/48` precedes `203.0.113.0/24`, since sorting is textual. The new list's version also arrives in that `POST /v1/organizations/ip_allowlist` response, as `ip_ranges_version`.